**Q: Our Zoom integration makes a pile of REST calls and throws away most of each response. How would Zoom's GraphQL API change that?**

The GraphQL reference in the partner-built Zoom plugin, from Anthropic's knowledge-work-plugins repository, compares the two APIs on exactly those points. The Zoom REST API has 600+ endpoints, each returning fixed data. Getting multiple resources takes multiple requests, and over-fetching (receiving more data than you need) is common. The beta Zoom GraphQL API has a single endpoint, and the client specifies the exact fields it wants. Multiple resources can come back in a single request, and the reference describes over-fetching as eliminated. One caveat applies: not every REST endpoint is available in GraphQL during the beta.